Downloading a clip through the Zoom Clips API takes a GET request to the clip's own path with `/download` added at the end:

```
GET /clips/{clipId}/download
```

The `clips.md` file in the rest-api skill of the partner-built Zoom plugin for Claude summarizes this endpoint as "Download a clip", files it under the Download tag, and gives its operation ID as `downloadClip`.